An auto repair shop owner links Gusto to Claude to get ready for payday and asks himself where the extra employee details go once they have been pulled in. The shared personal-data file of Anthropic's small-business plugin, small-business/shared/personal-data.md, addresses this case. It notes that Gusto and QuickBooks Payroll employee payloads, the records those tools return, carry dates of birth, SSN flags and home addresses, and that a vendor or card record carries the full number. When a tool result carries one of these never-reproduced fields, it is read for the step that needs it and then dropped. The file spells out what dropped means: the field is not copied into working notes, not echoed back to confirm, and not left in a rendered page.